iQuota Hotels, a plugin for searching and booking independent hotels, apartments and villas, appears in the Claude marketplace under two categories, Travel and Trips. Its listing shows the developer tier Verified. According to the marketplace, Verified plugins come from developers whose identity Anthropic has verified. The developer named on the iQuota Hotels listing is iQuota.